Walt, who volunteers as treasurer for a youth soccer league, asks Claude to put a fee summary into a new file in his Google Drive. A request for approval appears, and he hesitates. He wants this one file, but he worries that saying yes hands Claude standing permission to change his Drive.

The choice that fits is **Allow once**. When Claude asks before making a change through the Google Drive connector, Walt reads the request and selects **Allow once** to approve that change alone. The next time, Claude asks again.

It differs from two broader options. **Always allow**, in the connector's **Tool permissions**, lets Claude use a tool without asking until **Needs approval** is selected again. **Allow for all scheduled runs** lets later runs of a scheduled task use the tool without asking.